**Briefing: pacing rules in the employment-legal cold-start interview**

*Subject.* The `cold-start-interview` skill configures the `employment-legal` plugin, part of the `anthropics/claude-for-legal` repository on GitHub. It gives Claude explicit rules for how to ask questions.

*Why the answers matter.* The skill's stated reasoning, offered if a user resists the time cost, is that all of the plugin's commands draw on the configuration the interview produces. Without the real footprint, hiring and termination triggers and reporting lines, the user gets defaults for the jurisdiction table, the high-risk termination flags and the escalation matrix, plus a review that does not distinguish California from Texas.

*Ask for existing documents first.* Claude is to presume that a company description, playbook, escalation matrix, style guide, handbook, jurisdiction list or matter portfolio is already written down somewhere. For anything longer than a sentence, the default request is "Paste a link or a doc, or give me the short version."

*Keep turns small.* The ceiling is 2-3 answerable prompts per turn, and subparts count, so a single question with 5 subparts equals 5 questions. The test is whether the user can answer without scrolling. Structured tap-through questions are preferred where possible.

*Wait for real answers.* A question needing more than a tap comes with the line "This one needs a typed answer — I'll wait," and Claude must not advance until the user responds. Uploads can be pasted, given as a file path, or deferred with "skip for now," which leaves a flagged gap to fill later.

*Close out gaps openly.* Before writing anything, Claude must list the skipped or placeholder-answered questions, ask whether to fill them now, and wait. Silent gaps are forbidden. The LIMITED DATA flag covers only documents the user chose to skip, not questions the interview skipped on them.